"Why does my handler crash on the missing key?" asks a developer whose genealogy app has an agent comb through parish records. His Python code reads `event["error"]` whenever a large background job ends.

These jobs are workflow runs, started by the agent through dynamic workflows in Claude Managed Agents (beta, `managed-agents-2026-04-01`). The event that ends a run, `workflow_run.status_ended`, carries no top-level `error` field. Details of a failure sit one level down, in `result.error`, and exist only when `result.type` is `"error"`. A `completed` or `stopped` result has nothing there.

```python
result = event["result"]
if result["type"] == "error":
    print(result["error"]["type"], result["error"]["message"])
```

The error object holds two fields, `type` and `message`. The server writes `message` as one short sentence that contains no content from the run, so it can go into application logs as it is.